`worktree.sparsePaths` is a Claude Code setting for monorepos and large single-tree codebases. It applies when Claude creates a worktree: only the directories that a task needs are checked out. The setting is independent of the other large-codebase options, such as `claudeMdExcludes` and per-directory skills, and it layers with them rather than replacing them.